Claude Opus 4.8's progress updates, the messages it writes to the user during a long agentic run, can be shaped through the prompt. When their length or contents are not well calibrated to your use case, do two things: describe explicitly what the updates should look like, and provide examples of them.